# How to add a Google Cloud KMS key to a Claude Enterprise organization

An Owner or Primary Owner follows this procedure to give Claude Enterprise a customer-managed encryption key (CMEK). Have the key's full resource name ready.

**Before starting, accept three consequences.** The organization gets one key, which applies to all of it and can't be removed or replaced. Some features turn off or change for every user. If anyone deletes the key, the data it protects is beyond Anthropic's recovery, just as with a key attached to a Claude Platform workspace. For a trial run, use a separate organization.

1. In claude.ai, open **Organization settings**, go to the Data and privacy page, and find **Encryption keys**. Claude Platform administrators work elsewhere: on the Claude Console's Data retention page, selecting **Organization** from the top dropdown menu if the section is hidden.
2. Click **Add key**, type a **Display name**, and choose **Google Cloud KMS**.
3. Select the checkbox stating that you have read the CMEK documentation, then click **Continue**. Claude Enterprise asks now because adding is the irreversible step. Claude Platform asks later, between **Save** and **Confirm**, when a key is attached to a workspace.
4. Compare the **Organization label** in the dialog box with the labels on your key.
5. Paste the full resource name into **Key resource name** and click **Add**.
6. Wait for the outcome. On **Encryption key configured.**, click **Done**. On **The encryption key couldn't be added.**, find the cause and retry.

After success, the key protects data written from that moment forward. Finish by telling your users which features changed.